**The Admin role in claude.ai and Inference hooks setup**

**Admin** is a claude.ai role that lacks the `organization:manage` permission. Configuring Inference hooks, the feature that holds prompts and tool calls for a verdict from an organization's AI security server, requires that permission, so an Admin can't do it. The roles that carry `organization:manage` are **Owner** and **Primary owner**, and no others. The plan matters as well: Inference hooks are offered to Claude Enterprise organizations only.